A wealth management operations lead is asked by his director why Claude, which already writes well and reasons about finance, would need extra material to handle the firm's quarterly client review routine. He wants a plain way to explain it.

The skill-creator skill in Anthropic's financial-services repository offers a definition he can use. It describes skills as modular, self-contained packages that extend Claude's capabilities by providing specialized knowledge, workflows and tools. It compares them to "onboarding guides" for specific domains or tasks. In the guide's words, they "transform Claude from a general-purpose agent into a specialized agent equipped with procedural knowledge that no model can fully possess." The operations lead can tell his director that the firm's own steps for a client review are that kind of procedural knowledge, and that a skill is the package that hands those steps over, much as a new hire receives an onboarding guide.